**Our firm has customized Wealthbox quite a bit, with our own fields and record types. Does the Claude connector only handle the standard stuff?**

It handles more than standard records. The Wealthbox connector for Claude works with the custom objects and custom fields specific to your firm, and its tool list includes `CreateCustomObject`, `GetCustomObject`, `GetCustomObjectType` and `GetCustomFieldValue`. It also helps with the upkeep around records: it adds comments and tags to keep them organized, and it links related contacts together. Tools named `CreateComment`, `AddTag`, `CreateTag` and `AddRelatedContact` appear on the marketplace listing. Beyond client data, the connector can look up users, teams and workspaces across your organization.